**Q: Once I've shared a Voltn file through Claude, can I tell whether anyone opened it? And am I stuck with the link as it was made?**

You can check, and you can still change the link. With the Voltn connector for Claude, you can see who viewed or downloaded a share. You can also look at the full activity of a file or a folder, and at its version history. Links stay under your control after they are created, since you can extend or revoke them at any time. These abilities appear under the heading "Stay in control" in the Claude marketplace listing for Voltn, a European file sharing and collaboration platform.